Developers looking for performance benchmarks and for strategies to bring Claude into their development workflows are promised both in an on-demand session by Anthropic and the app development platform Lovable. The presenters deliver them by coding live and by sharing details of how customers use and adopt the technology. The session is the webinar titled "Building for production ready use-cases: How Lovable scales with Claude".